A school's timetable-planning agent is set up so that certain actions wait for a staff member's go-ahead. In testing, the developer sees those actions finish before anyone has answered. Her tool-running program uses the official SDK, and its dependency was pinned long ago.

On a self-hosted Claude Managed Agents server, the SDK version decides how an SDK worker (a program built with the SDK that executes a session's tool calls) treats permissions. A worker built on an earlier version runs every tool call as soon as it arrives. That includes calls that need approval and calls that a policy denies.

The worker in the latest SDK version behaves differently. It holds a tool call that needs approval until the approval comes, and it never runs a call that a policy denies. The fix is to update the SDK to the latest version and rebuild the worker before production use.